Porting a test helper from one project into another means the agent needs both repos at once, and a single Claude Managed Agents (beta) session supports that. Each repo is described separately, with its own three required fields: `type`, `url` and `authorization_token`. In Python:

```python
resources=[
    {"type": "github_repository",
     "url": "https://github.com/owner/project-a",
     "authorization_token": os.environ["GITHUB_TOKEN"]},
    {"type": "github_repository",
     "url": "https://github.com/owner/project-b",
     "authorization_token": os.environ["GITHUB_TOKEN"]},
]
```

That list is the `resources` argument of `client.beta.sessions.create`.